A product director has automated a handful of chores across her department, yet releases arrive no sooner than before. She asks what a bigger ambition would look like. Pooja Brown, CTO of Tribe AI, addressed that in Anthropic's case study on the company, which builds AI products for large enterprises. Brown said many companies take little pieces and automate them with Claude. Tribe's aim, she said, is to change the customer's entire development lifecycle, "from the minute you finish a meeting to shipping the outcome of that meeting to production." She tied this to what Tribe offers: "We're not here to sell AI. We're here to sell outcomes." The outcomes she listed were doing things faster, doing them better, differentiating with customers and reducing cost.